Short question sessions inside an app are how one body of research on young consumers is gathered. The young people give their answers in the Cafeteria app, and Cafeteria labels this audience Gen Next. When a team uses the Cafeteria connector listed in the Claude marketplace, the Gen Next responses it queries, limited to those its organization can access, are answers that Cafeteria collected in those sessions.